**Q: I believe Python Agent SDK hooks all get ten minutes by default. Does that apply to my prompt-submit hook, and is the timeout in milliseconds if I set my own?**

Both beliefs need adjusting. The `timeout` field of `HookMatcher`, the dataclass that matches hook callbacks to events or tools in the Python Agent SDK (`claude-agent-sdk`), is measured in seconds. When you omit it, a per-event default applies: 600 seconds for most events, but 30 seconds for `UserPromptSubmit`, the event called when a prompt is submitted. The field's type is `float | None`. This matcher sets a 90-second timeout:

```python
async def my_hook(input, tool_use_id, context):
    ...

HookMatcher(hooks=[my_hook], timeout=90)
```